`claude_args` is the Claude Code Action input through which the action's FAQ recommends handling tool permissions. Its advice is to be specific and enable only what is necessary. Tools are allowed by passing the `--allowedTools` flag inside that input. The FAQ shows an example that names just two families of Bash commands, allowing npm and git commands without asking:

```yaml
claude_args: |
  --allowedTools "Bash(npm:*),Bash(git:*)"  # Allows npm and git commands without asking
```